**Bearer tokens returned for a grant**

Bearer tokens are what an authorization server returns when a self-hosted Claude Managed Agents deployment presents a valid workload authorization grant, its signed JWT. Three rules govern them. They are short-lived, they come without refresh tokens, and each carries an audience that only one server accepts: the MCP server named in the request's `resource` parameter.